**Q: How long can the signed JWT last on a Claude Tag `oauth2_jwt_bearer` credential? I set a custom value and want to undo it.**

The `jwt_lifetime_seconds` field sets how many seconds each JWT is valid, from 1 to 3,600. Sending null through the Claude API's beta Update Bundle Credential endpoint resets it to 300. Omitting the field is different: a field left out of an `oauth2_jwt_bearer` update keeps its current value. Because this changes a field of `auth`, the request also needs `private_key`:

```json
{
  "auth": {
    "type": "oauth2_jwt_bearer",
    "jwt_lifetime_seconds": null,
    "private_key": "<unencrypted RSA private key in PEM format>"
  }
}
```